On migration morning, Liam emails forty developers and tells them to sign in to Claude Enterprise with their company credentials. Within minutes several reply that they have no account, even though single sign-on (SSO) was set up last week.

The likely cause is how SSO is configured. If a Claude Enterprise organization's SSO is login-only, signing in does not create accounts, and users must be invited manually. Liam can invite people by hand with "Add member" or "Bulk add", but the intended order for a rollout is to enable provisioning first. Either JIT (just-in-time) provisioning or SCIM provisioning, the directory sync from the identity provider, should be enabled before developers are directed to log in to Claude Enterprise.